# How to fix a Claude Code deny rule that matches no tool

When an interactive Claude Code session starts, a row like this can appear under the startup banner:

```text
⚠ Deny rule Bsh matches no tool · check for typos
```

The row identifies a deny or ask permission rule whose tool name Claude Code doesn't recognize, and it repeats the rule exactly as it was written. Such a rule doesn't reach the tool you had in mind: a deny rule spelled `Bsh` isn't applied to Bash.

1. **Work out the correct name.** Look the tool up in the Claude Code tools reference, which lists canonical names. A typo is one cause. Another is copying the label that a tool displays in the transcript, because a deny rule using that label in place of the canonical name isn't applied to the tool either.
2. **Locate the rule.** Run `/permissions` in the session and select the rule. Its details state the origin, for example `From project local settings`, or `From CLI argument` when the rule came from a `--disallowedTools` value.
3. **Correct it where it lives.** Change the tool name in that settings file or flag value, for example from `Bsh` to `Bash`.
4. **Escalate managed rules.** If the details say `From enterprise managed settings`, the rule is part of the settings your organization deploys, and you can't change it yourself. Forward the row to whoever maintains those managed settings.

The row is the interactive form of the warning from v2.1.305 onward. Before that version, an interactive session printed the longer "matches no known tool" message on stderr at startup.